`interact` is the view-pdf skill's tool for every action taken after a PDF has been opened in the pdf-viewer plugin. Each call takes a `viewUUID`, which identifies the open viewer, plus one or more commands. The skill tells Claude to batch multiple commands into one call through the `commands` array, where they run sequentially. It also says to finish each batch with `get_screenshot`, so the changes can be verified visually.